**Q: If the remote engine vets file paths on its own while Claude Desktop is away, does that mean Claude can freely edit anything in the allowed folders?**

No, the other restrictions still hold. In a Claude Desktop SSH remote session, the Claude Code engine can check a path against `allowedWorkspaceFolders` itself on a Linux or macOS host, if Claude Desktop 6.6395.0 or later started it. A call inside the allowed folders then goes on, but it remains subject to your read-only entries and to the session's permission mode. A call outside the allowed folders fails.

One more rule applies to a session that runs in its own git worktree: an edit outside that worktree fails too.